claude-mythos-preview, claude-mythos-5, claude-mythos-5-1 and claude-mythos-5-2 can all be set up to examine and modify text files through the Messages API. The same holds for the Fable line, where claude-fable-5, claude-fable-5-1 and claude-fable-5-2 are supported. An application built on any of these seven models gets the capability by adding the text editor tool, named `str_replace_based_edit_tool`, to the request's `tools` list.